Tomás is deep in a debugging conversation with Claude when he remembers that his dependency audit is due to start soon. He would like to stop it without clicking away through sidebars and forms, and he has also lost track of what else he has automated.

In Claude Code Desktop, scheduled tasks can be managed in plain language. Asking Claude in a local Desktop session lets him list, create, edit, and pause tasks. Since his debugging session is a local one, Tomás types:

```
pause my dependency-audit task
```

Then, to see everything he has set up:

```
show me my scheduled tasks
```

The same approach works when he later wants a new task or a change to an existing one. To delete a task or read its run history, he can use the task's detail page in the **Code** tab.